Answers with "a smarter, more human vibe" that feel "less bullet point-y and less robot-generated" are what one writing-tool founder credited to a model's tone and personality. The speaker was Nathan Baschez of Lex, quoted in Anthropic's case study, and the model was Claude, which he said is "like a sage editor" and whose output he found more natural and human-like.